**Decision Guide: Control Level and Problem Complexity**

The decision framework in Anthropic's guide "Building Effective AI Agents" asks teams to match architectural complexity to business value, not to choose by technical sophistication. Enterprise teams are to consider the level of control they need, the complexity of the problem domain, their resource constraints, and whether they need deep domain expertise. The first two questions lead to these recommendations.

**What level of control is needed?**

- If control requirements are high (regulatory compliance, financial transactions, safety-critical operations), start with single agents or sequential workflows. A team that must explain a decision to auditors, regulators or executives needs predictable, traceable behavior. The guide notes that a single agent handling loan approvals with clear decision criteria is far easier to audit than a multi-agent system in which three different AI models collaborated on the recommendation.
- If they are moderate (customer support, content creation, data analysis), consider a hierarchical multi-agent system, where a supervisor agent can enforce business rules while specialist agents handle the complexity.
- If they are low (research, brainstorming, complex analysis), collaborative multi-agent systems become viable. The guide calls their unpredictability in this setting "a feature, not a bug."

**How complex is the problem domain?**

- Single-domain problems, such as answering product questions, processing returns or generating reports, are handled efficiently by single agents.
- Multi-domain but predictable problems, such as employee onboarding, compliance workflows or standard analysis tasks, fit sequential or parallel workflows. Here the steps can be mapped out, but each stage needs different expertise.
- Complex, open-ended problems, such as strategic analysis, research projects or system troubleshooting, point to multi-agent architectures.